Creating the agent, environment and vault for the Sentry triage quickstart for Claude Managed Agents is done with `ant apply --yes agents environments vaults`, which writes the resulting IDs into `claude-lock.json`. Before that, the Sentry slugs are saved to `sentry-config.json`, an ignored file. Afterward, `oauth_setup.py` runs, but only when the vault lacks a credential for `https://mcp.sentry.dev/mcp`. One script carries out all three steps, given ant 2.0 or later, `jq` and `uv`: `./agents/setup.sh`.